**My understanding was that `"us"` is shorthand for a default US region like `us-east5` when calling Claude through Google Cloud. Right?**

No, those are two different endpoint types on Claude Models on Google Cloud (Google managed), and they route differently. The value `"us"` is a multi-region endpoint, so a request can go to any region in the United States. The value `"eu"` does the same across the European Union.

A name such as `"us-east5"` or `"europe-west1"` is a regional endpoint, and requests go only to that one region. Regional endpoints are limited to Claude Sonnet 4.6 and earlier models.

The third type, `"global"`, has the widest reach. It sends requests to any region with available capacity.